# How to page through a tunnel's certificates with curl

These steps use the List Tunnel Certificates endpoint of the Claude API's Tunnels API. The Tunnels API is a research preview that may change without a deprecation period.

**1. Set the tunnel ID.** Put the tunnel's `tnl_...` ID in `TUNNEL_ID`. It fills `tunnel_id`, the endpoint's single path parameter.

**2. Send the first request.**

```bash
curl https://api.anthropic.com/v1/tunnels/$TUNNEL_ID/certificates \
    -H 'anthropic-version: 2026-10-21' \
    -H 'anthropic-beta: mcp-tunnels-2026-06-22' \
    -H "Authorization: Bearer $ANTHROPIC_API_KEY"
```

The endpoint accepts `anthropic-version` (a string), `anthropic-beta` (an array of AnthropicBeta values) and an optional `anthropic-workspace-id` (a string). For the Tunnels API, `anthropic-beta` has to include `mcp-tunnels-2026-06-22`.

**3. Pick a page size.** Without the `limit` query parameter, a page holds at most 20 certificates. You can raise `limit` as far as 1000.

**4. Follow the cursor.** Read `next_page` from the response. A null value means you have reached the end. Otherwise, store it in `NEXT_PAGE` and send it back as the `page` query parameter:

```bash
curl -G https://api.anthropic.com/v1/tunnels/$TUNNEL_ID/certificates \
    --data-urlencode "limit=100" \
    --data-urlencode "page=$NEXT_PAGE" \
    -H 'anthropic-version: 2026-10-21' \
    -H 'anthropic-beta: mcp-tunnels-2026-06-22' \
    -H "Authorization: Bearer $ANTHROPIC_API_KEY"
```

The cursor is opaque, meaning you pass along the value from an earlier `list_tunnel_certificates` response exactly as received rather than building or parsing one. Repeat this step until `next_page` comes back null.